**Exercises: which project does the client use?**

Each exercise concerns a beta SDK client for Claude Models on Google Cloud (Anthropic managed), the Claude API that Anthropic operates behind a Google Cloud project. Predict the project before reading the answer.

**1.** The environment holds `ANTHROPIC_GOOGLE_CLOUD_PROJECT=alpha` and `GOOGLE_CLOUD_PROJECT=beta`, plus a workspace ID. Ruby code calls `Anthropic::GoogleCloudClient.new`.
*Answer: `alpha`.* The Anthropic-specific variable is consulted before the generic Google one.

**2.** Same environment, with this Python code:

```python
from anthropic import AnthropicGoogleCloud

client = AnthropicGoogleCloud(project="gamma", workspace_id="wrkspc_...")
```

*Answer: `gamma`.* An argument to the constructor beats any variable. Ruby shares the names `project` and `workspace_id`. The TypeScript and PHP equivalents are `project` and `workspaceId`, and Rust calls `.project()` and `.workspace_id()` on `google_cloud::ClientBuilder::from_env()`.

**3.** Same environment. A Java backend is configured by calling `.project("delta")` on `GoogleCloudBackend.builder().fromEnv()`.
*Answer: `delta`.* The explicit value wins even though the builder reads the environment. `.workspaceId()` does the same job for the workspace. A Go program gets this effect from `Project` and `WorkspaceID`, and a C# program from `Project` and `WorkspaceId` on `GoogleCloudClientOptions`.

**4.** Only `GOOGLE_CLOUD_PROJECT=beta` and a workspace ID are set. TypeScript code calls `new AnthropicGoogleCloud()`.
*Answer: `beta`.* The generic variable is next in line when the Anthropic-specific one is absent.

**5.** No project variable is set and the constructor receives no project.
*Answer: it depends on the credential.* The client turns to the project that Application Default Credentials reports, Application Default Credentials being the way these clients get their Google access token. Only a credential type that carries a project can supply one.